**Can the summarizing step in Claude API compaction get refused? If so, what happens to my history?**

It can. The call that writes the compaction summary is subject to safeguards. If they decline it, the response has `stop_reason: "refusal"` and no summary is produced. Hold on to your original messages, since there's no summary to stand in for them.

With threshold compaction specifically, you'll still see a `compaction` block in the response, but its `content` is `null`, so the block's presence doesn't prove a summary exists. Don't expect another model to step in either: fallback doesn't run for a declined summary.